**Using the Edit and Write tools again after `File is not valid UTF-8`**

The Edit tool in Claude Code can work on a refused file once its bytes decode as UTF-8. Convert the file to UTF-8, or repair the invalid bytes if it was supposed to be UTF-8 already, then ask Claude to repeat the edit. The Write tool can replace the entire file with new UTF-8 text, but only after the existing file has been deleted.